The `logger` client option of the Anthropic TypeScript SDK (`@anthropic-ai/sdk`) sets where the SDK writes its log messages. When the option is left out, messages go to `globalThis.console`. Most logging libraries can be supplied instead, among them pino, winston, bunyan, consola, signale and @std/log. If a logger doesn't work, Anthropic asks that you open an issue.

```typescript
import pino from "pino";

const logger = pino({ level: "debug" });

const client = new Anthropic({
  logger: logger.child({ name: "Anthropic" }),
  logLevel: "debug"
});
```